# Code review: clearing config for a Claude API agent that uses memory

**Change under review (Python).** The agent has the memory tool (`memory_20250818`) and a `read_file` tool, and the author adds tool-result clearing, which drops old tool results from the context window.

```python
betas = ["context-management-2025-06-27", "compact-2026-01-12"]
context_management = {
    "edits": [
        {
            "type": "clear_tool_uses_20250919",
            "trigger": {"type": "input_tokens", "value": 200_000},
            "keep": {"type": "tool_uses", "value": 6},
            "clear_at_least": {"type": "input_tokens", "value": 30_000},
        },
        {
            "type": "compact_20260112",
            "trigger": {"type": "input_tokens", "value": 180_000},
        },
    ],
}
```

**Comment 1, blocking.** The clearing edit has no exclusion for memory, so the agent's memory reads and writes can be cleared and it could lose track of what it just saved. Anthropic's memory tool documentation explicitly recommends the exclusion when the two features are layered. Add this entry to the clearing edit:

```python
"exclude_tools": ["memory"],
```

**Comment 2, blocking.** These thresholds match the Claude Cookbook demo of March 20, 2026, where they were picked so that clearing, compaction and memory would all activate in one run. Both triggers sat above the first batch of about 167K tokens. The second batch raised context to about 330K, clearing fired first and left about 210K, and compaction followed. That tuning was not a production recommendation. Trigger thresholds, custom instructions and excluded tools are knobs to set from this agent's own pattern of context growth.

**Comment 3, question.** Clearing solves tool-result bloat at the cost of removing old results from context. With `keep` at 6, earlier `read_file` results disappear when clearing fires. Can the agent fetch those files again if it needs them? Please confirm before merging.